**I'm an attorney considering Claude for my practice. Has Anthropic written anything aimed at legal work?**

Anthropic has an article on exactly this subject in the Claude Help Center at support.claude.com. Its title is "Using Claude for Legal Work: Privilege, Confidentiality, and How to Think About Configuration", and it is listed in the "Privacy and legal" collection. The article covers three topics for people who use Claude for legal work: privilege, confidentiality, and how to think about configuration. The same collection also holds an article on where to learn more about Anthropic's privacy practices.